A vineyard owner whose books close on 30 June asks how sales went in the first quarter, and he means the months just after his books closed. The currency and locale rule in Anthropic's Small Business plugin reads the request his way. "This quarter," "year to date," "FYTD" (financial year to date) and "last financial year" resolve against the stored `Financial year end` field, not the calendar year, unless the owner says calendar.

For a business with a 30 June year end, "Q1" means July to September. If the vineyard owner wants calendar periods, he has to say calendar. The rule also tells skills to resolve the financial-year dates once per run and reuse them, so the periods in one run all rest on the same dates.